If responders begin accepting Claude's incident diagnoses without pushback, the team's culture has regressed, and grading replayed incidents will not reveal it. Anthropic's On-Call Kit tells teams to look for that change in the threads themselves. Whether humans keep cross-examining is named as outside the scope of the kit's replay evaluation, under the heading "What this doesn't measure" in `eval/replay.md`.